A veterinary clinic chain runs an appointment agent that was built for Claude Opus 5.5. The developer plans to change only the model name to Claude Fable 5.2 and leave everything else as it is.

That plan skips two jobs. Claude Fable 5.2 behaves differently from earlier models in several ways, so anything written for Claude Opus 5.5 or Claude Fable 5.1 needs a review: the system prompt, the skills, and the harness (the code that runs the agent). The effort setting, which controls how much the model thinks, shouldn't be copied over either, because the amount of thinking at a given level can differ between models. Rerun the effort sweep: start at `high`, the Claude API default for Claude Fable 5.2, then try other levels against the clinic's own evals. Apply prompt edits in new conversations only, since a changed `system` value can cause a 400 error on resumed ones.